**Decision guide: which list and which ID for Managed Agents files in Java**

Claude Managed Agents (beta, Anthropic Java SDK) offers two listings for a session and several IDs. Pick by the question being asked.

**To see what is attached to the session,** call `client.beta().sessions().resources().list(session.id())`. Each item of `.data()` is one variant of a discriminated union, so `id()` and `_type()` are read after unwrapping. `isFile()` pairs with `asFile()`, and `isGitHubRepository()` pairs with `asGitHubRepository()`.

```java
for (var entry : client.beta().sessions().resources().list(session.id()).data()) {
    if (entry.isFile()) {
        System.out.println(entry.asFile().id() + " " + entry.asFile()._type());
    } else if (entry.isGitHubRepository()) {
        System.out.println(entry.asGitHubRepository().id() + " " + entry.asGitHubRepository()._type());
    }
}
```

**To fetch what the agent produced,** use the files listing, `client.beta().files().list(...)`, with `scopeId(session.id())` and `addBeta("managed-agents-2026-04-01")` on `FileListParams`. Mounted inputs are mixed in with the outputs there, which is why download code includes `if (!entry.downloadable().orElse(false)) continue;`.

**To detach a file from the session,** pass the resource ID, not the file ID. A resource returned by `resources().add(...)` has an ID starting with `sesrsc_`. That value is the first argument of `delete`, and the session is identified inside `ResourceDeleteParams` from `com.anthropic.models.beta.sessions.resources`.

```java
client.beta().sessions().resources().delete(resource.id(), ResourceDeleteParams.builder()
    .sessionId(session.id())
    .build());
```

**To mount an upload,** pass the file ID: the `file.id()` returned by `client.beta().files().upload(...)` goes into `fileId(...)` on `BetaManagedAgentsFileResourceParams`.